**Q: I build the assistant message by hand as dicts before the next request. Which block types and fields should carry over in an agent that uses context management?**

The Python agent loop in the Claude Cookbook context engineering notebook preserves four types from `response.content`: `text`, `tool_use`, `thinking` and `compaction`.

```python
if block.type == "text":
    serialized.append({"type": "text", "text": block.text})
elif block.type == "tool_use":
    serialized.append({"type": "tool_use", "id": block.id,
                       "name": block.name, "input": block.input})
elif block.type == "thinking":
    serialized.append({"type": "thinking", "thinking": block.thinking,
                       "signature": block.signature})
elif block.type == "compaction":
    serialized.append({"type": "compaction", "content": block.content})
```

A `tool_use` block keeps `id`, `name` and `input`. A `thinking` block keeps both `thinking` and `signature`. A `compaction` block keeps `content`, the summary that replaces prior turns. The list becomes the content of the appended `assistant` message.